A cloud-storage cleanup agent copies old project folders to an archive, verifies the copy, and then deletes the originals. Verification takes minutes, so the developer moved it to the background. The prompt's "verify first" line is the only thing guarding the delete tool.

That guard is insufficient with async tools on the Claude API. An async call is a custom tool call answered first with a running result (`"status": "running"`), with the real output sent later. While such a call runs, Claude, on any model that supports async tools, can call a risky tool before an approval or a check has passed. A deploy and a payment are typical risky tools, and this delete is another.

The check belongs in the application's own code. The delete handler should look at whether verification for that folder has passed, and it should delete nothing until it has.